Which board should be assumed when a user asks to provision an M5Stack device without naming the model? The m5-onboard skill in the cwc-makers plugin answers that Claude should assume a Cardputer-Adv and leave the default alone. A user who mentions a Core2, CoreS3, Basic or Fire falls outside that default, so the skill has Claude state the matching variant on the command line. The setting involved is the `--variant` option of `onboard.py`, whose default is `--variant cardputer-adv`.